**Comparing the two skills of the Qodo plugin**

The Qodo plugin for Claude Code offers two skills, qodo-get-rules and qodo-pr-resolver. They differ in when they act, what they fetch, and how they are started.

**Timing.** The qodo-get-rules skill acts when code is about to be written, edited, or refactored. The qodo-pr-resolver skill works on the current branch's pull request and the review comments that Qodo has made on it.

**What each one fetches.** With qodo-get-rules, the plugin queries Qodo's rules database through semantic search and returns the applicable coding standards, ranked by their relevance to the current task. With qodo-pr-resolver, it retrieves AI-generated review comments from Qodo so that the issues can be fixed.

**How each one starts.** A user runs `/qodo-get-rules` before beginning a coding task, and that skill also triggers on its own during code generation and refactoring. The other skill is invoked with `/qodo-pr-resolver`.

**Supported platforms.** The qodo-pr-resolver skill supports five: GitHub, GitLab, Bitbucket, Azure DevOps, and Gerrit.

**Safety features.** Two features of qodo-pr-resolver address repeated review. Oscillation prevention detects when a fix would reverse a prior decision. Automatic deduplication removes duplicate findings across multiple review rounds.